Claude for Law School Clinics, the `legal-clinic` plugin in Anthropic's claude-for-legal repository, has some features that reference external integrations: document management, launch trackers, eDiscovery, case management and regulatory feeds. None of these is bundled with the plugin. If the user's environment has an MCP server (a connector to the outside system) for one of them, the relevant features will use it. Otherwise the plugin falls back to file upload and manual workflows.